An upgrade is planned for the sign-in path behind a car-wash franchise's membership agents. The administrator intends to rerun only the check that failed last month, and to do it mid-morning while agents handle renewals.

Both parts of that plan need to change. The agents belong to a self-hosted Claude Managed Agents deployment whose workload authorization grants are accepted by a Keycloak realm. The realm's tests include removing each role, changing the MCP server's URL in the scope mappers, changing the **Custom audience mapping** value, and replacing the `jwt-claim-enforcer` executor's claim name.

After any upgrade, repeat the tests while no agent works, because every change but the role removal can stop any agent. If a test fails, fix that check and then repeat every test, including those that passed.